To see what a Team or Enterprise plan organization spends on Claude for M365 (the Claude add-ins for Excel, PowerPoint, Word, and Outlook), an administrator downloads plan usage as a CSV file. The download is offered in the admin console, on the usage analytics dashboard. This route assumes that people sign in directly with their Claude accounts. With a third-party platform such as Google Cloud Vertex AI or an LLM gateway, spend is followed in the cloud provider's billing console and the gateway's logging.